**The API key object in a List API Keys example response**

An API key object, in the example response of the Claude API's List API Keys endpoint (`GET /v1/organizations/api_keys`), has these fields: `id`, `created_at`, `created_by` (holding `id` and `type`), `expires_at`, `key_type`, `name`, `partial_key_hint`, `principal`, `scope`, `status` and `type`, whose value is `"api_key"`.

```json
{
  "id": "apikey_01BcDeFgHjKmNpQrStUvWxYz",
  "created_at": "2024-10-30T23:58:27.427722Z",
  "created_by": {
    "id": "user_01WxYzAbCdEfGhJkMnPqRsTu",
    "type": "user"
  },
  "expires_at": "2024-10-30T23:58:27.427722Z",
  "key_type": "user",
  "name": "Developer Key",
  "partial_key_hint": "sk-ant-api03-R2D...igAA",
  "principal": {
    "type": "user_actor",
    "user_id": "user_01WxYzAbCdEfGhJkMnPqRsTu"
  },
  "scope": {
    "type": "workspace",
    "workspace_id": "wrkspc_01AbCdEfGhJkLmNpQrStUvWx"
  },
  "status": "active",
  "type": "api_key"
}
```